One slow tool or unanswered prompt does not hold up other calls in the TypeScript reference loop for Claude Managed Agents (beta), because steps are started and never awaited. Work that has become unnecessary is cancelled through an `AbortSignal`, which the application's `callTool` and `approvedByUser` functions receive and should obey. A failure in a cancelled task is dropped silently, whereas every other task failure is logged before `process.exit(1)`. The function doing this after each event is `updateTasks`, which compares needed `steps` with existing `tasks` by the key `${step.name} ${call.id}`:

```typescript
for (const [key, task] of tasks) {
  if (!steps.has(key)) task.abort();
}
```